During her first placement, a student teacher sees children stare at their lab results with no idea what to write, and she wants prompts that get them moving without handing over the answer. The science reference of Anthropic's `k12-lesson-differentiation` skill accepts three such below-level scaffolds under rule R4.

Guiding or analysis questions sequence observation → connection → meaning: "What changed? What stayed the same? What do you think caused that?"

Sentence supports structure the CER, the explanation students write: "I claim ____. My evidence is ____. This supports my claim because ____."

Prior knowledge activation links back to an idea the class already worked out: "Remember when we figured out [prior concept]? How might that help explain what you're seeing now?"

Each one leaves the blanks and the reasoning to the student, which fits R4's goal of supporting students through the inquiry rather than around it.